**Two teammates need our new Claude Enterprise admin key. Can they each look it up in claude.ai settings whenever they want?**

No, the settings page won't serve as the place to retrieve it. When you create an Enterprise Admin API key in claude.ai, the full secret appears one time, at creation, and isn't shown again. You'll recognize it by its prefix, `sk-ant-api01-`. Copy that value while it's on screen and put it directly into your secrets manager, which then holds the copy that your programs and teammates rely on. Whoever creates the key should have the secrets manager ready before clicking **Create**.